Players of a fantasy role-playing game wait several seconds in silence whenever Claude fills in a long quest description through a `create_quest` tool. The developer already streams the reply from the Claude Messages API, yet nothing arrives while that one argument is being written.

The gap comes from the default behavior: the API buffers each key and value of a tool's `input` until it is complete, and only then sends it as several chunks of partial JSON. Long values therefore produce delays between events.

Tool use supports fine-grained streaming for parameter values, which is the feature that fits this case. It is switched on per tool with `eager_input_streaming`. The developer enables it on `create_quest`, whose description is long, and can leave a small tool such as a dice roller without it.